**Promptable and non-promptable offerings on Claude Platform**

When you build a product on Claude Platform, the people who use it are your end customers. Each offering you give them belongs to one of two classes. A promptable offering lets end customers give Claude open-ended instructions and receive open-ended output. A non-promptable offering reliably restricts the instructions, the output, or both.

The distinction becomes relevant when you offer your end customers Enterprise Frontier Safeguards (EFS) or, on certain models, zero data retention (ZDR). Three situations make it especially important: you want to serve end customers who aren't eligible, your product uses Claude in more than one way (a recap and a chat, for example), or you plan to change what end customers can enter or see.

Two practical things follow from the classification. It sets which end customers you can serve, and it sets how many user profiles you need.

The rule for promptable offerings comes from the amount of control that end customers have. Their access is close to general API access, and they are the ones who decide what Claude is used for. For that reason, every end customer of a promptable offering has to be eligible for EFS at the time you first serve them with EFS. Eligibility for ZDR follows the same rule.

An end customer who isn't eligible is not shut out of a promptable offering. You can still serve that customer with standard data retention and human review.